**Multi-step research without step-by-step instructions**

A project tracker names an engineer, the engineer's weekly Slack updates cite a cost figure, and that figure has to be checked against other records. A user does not need to dictate each hop in a chain like this when working in Claude Cowork. From one starting resource, Claude takes new search terms out of what it reads, moves from people to their updates and on to the referenced data, and resolves conflicts between sources, sustaining the effort however many steps are needed.